**Is Claude's task budget per API request, or per conversation?**

Its unit is one agentic turn, also called an agentic loop. For task budgets (a Claude API beta using the header `task-budgets-2026-03-13`), a turn means everything Claude does in response to a single user message that carries no tool results.

One turn can stretch over several API requests. Suppose a user asks for a repository audit, Claude calls a tool, your client sends the result in a second request, and another tool result follows in a third. All three requests belong to the same turn, so they draw on the same budget rather than each receiving a separate allowance.